An agency works with clients in Slack channels that include outside people, and its administrator wants a set of access already used in internal channels to be available there too. In Claude Tag, that set is an access bundle. The Claude Code 2.1.275 changelog added attach conditions for access bundles in Claude Tag settings. With them, an Owner can let a bundle also apply in channels with guests or in Slack Connect channels, not just in member-only channels. The Owner role is the one named for this choice, so if the administrator is an Owner she can set the attach conditions herself in Claude Tag settings, and otherwise she takes the request to an Owner.